A project that needs its Claude API requests to run under API version `2026-10-21` should check which release of the Anthropic TypeScript SDK it has installed. The SDK takes its API version from its major version, so a project on an earlier release gets there by upgrading `@anthropic-ai/sdk`. The earliest release that uses `2026-10-21` is version 1.0.0.